**My understanding is that nav-tieout only compares one LP's statement line by line and stops there. Is that all it does?**

It does more than that. After the line-by-line comparison, the nav-tieout skill in the statement-auditor plugin of Anthropic's financial-services repository lists three additional checks:

1. Ending capital on the limited partner's (LP's) statement must equal beginning capital on the next period's draft. This check applies if that draft is available.
2. The ending capitals of all LPs must sum to the fund's net asset value (NAV), within rounding.
3. The commitment, unfunded and recallable figures must agree to the commitment register.

The first check looks across periods, the second looks across all of the fund's LPs, and the third compares the figures with the commitment register.